**Q: My coding agent doesn't use prompt caching. Are Anthropic's published per-attempt costs for Claude still comparable to mine?**

Not directly, because those costs assume caching in the agent loop. Anthropic's internal agentic-coding benchmark prices each attempt the way a customer's organization is metered, at list prices, using the runs' own usage records:

- The earlier prompt carried into each agent-loop request is priced as a cache read.
- The new tokens in that request are priced as a 5-minute cache write.
- Each call to an advisor (a second model consulted during the task) uses no cache and is priced from its recorded tokens.

A figure such as $0.84 USD per attempt for Claude Opus 5.5 at `medium` effort reflects that cached pricing, which an uncached agent does not get.